`sns.color_palette("colorblind")` is the seaborn call that the data-visualization skill in Anthropic's Data Analyst plugin recommends as its colorblind-friendly palette. The name `sns` is the alias under which the skill's Python setup imports the seaborn library:

```python
import seaborn as sns

sns.color_palette("colorblind")
```

The recommendation sits in the skill's color-blindness guidance, next to its rule against relying on color alone to distinguish data series.